A developer building a travel assistant in Rust notices that Claude asked for three lookups in one reply: flights, hotels and weather. The weather call failed, so his code skipped it and sent back two answers. He wonders whether that gap matters.

It does: every `tool_use` block needs a matching `tool_result`. A `tool_use` block is Claude's request to run a tool, and a `tool_result` block carries the outcome back, tied to the request by `tool_use_id`.

The Rust client in the Model Context Protocol (MCP) "Build an MCP client" tutorial, docs version 2026-07-28, keeps the pairing one to one. It iterates over the requests, calls each tool with `session.call_tool(params).await` on the MCP session, and pushes exactly one `tool_result` for each. Failed calls are included, with `is_error` set to true. Three requests therefore produce three results, even with the weather call failing.